**Q: I remember that Claude Code can only watch 10 published artifacts at a time, so I've been splitting my work across sessions. Is 10 still the cap?**

Ten was the earlier figure. Claude Code 2.1.299 (October 14, 2026) improved artifact watching so that a local session can watch up to 25 published artifacts at once, up from 10. The new number was stated for local sessions. If you're working locally on 2.1.299 or later and have, say, 18 published artifacts to follow, they fit in one session. Use `claude --version` to check which version you have installed.